**Our Claude requests use `container` with skills, plus server-side fallback. What happens to those two fields once we adopt message threads?**

Neither is something you set once and forget. In the message threads beta, the Claude API does not store the container `id`, so send `container` on every request that uses it. The `skills` inside `container` are a fixed field: they must keep the values from the create request, or the API returns a 400 error with the code `thread_fingerprint_mismatch`. Different skills call for a new thread, started with a create request that carries the full conversation.

The `fallbacks` field, which is used for server-side fallback, has an all-or-nothing rule. Either every request of the thread includes it or no request does, so make that choice before you send the create request.